The `tools` array is compared as a name-keyed set by the Claude API's preserved-thinking conversation check, so the position of each tool in the array is irrelevant. On models with preserved thinking, such as Claude Fable 5.2 and Opus 5.5+, a thinking block's `signature` records the set of tools along with the system prompt and earlier messages. Sending the same definitions in a new order is therefore not an edit. Changing a definition's content, such as appending a date to the `lookup_order` description, still is one.